How big must a delta be to be believed? A developer searching for a cheaper Claude configuration with an eval needs a numeric answer to that question before the first round of changes. The answer comes from repeat runs of the baseline with nothing altered, since any score or cost movement between those runs was not caused by an edit. A candidate whose improvement is smaller than that figure has not shown a believable gain. This figure is called the noise bar.